An agent that audits a hardware vendor's manuals for outdated part numbers needs three abilities: open files, list files and search text. Its developer has been switching off the other tools one at a time and worries about missing one.

Claude Managed Agents (beta) lets him start from nothing instead. The `agent_toolset_20260401` toolset takes two pieces of configuration. `default_config` is an object holding `enabled` and `permission_policy`, for example `{"type": "auto"}`. `configs` is a list of per-tool entries shaped `{"name": ..., "enabled": True}`. With `"enabled": False` in `default_config`, `configs` becomes an allowlist: only the tools named there are on.

```python
tools=[{
    "type": "agent_toolset_20260401",
    "default_config": {"enabled": False, "permission_policy": {"type": "auto"}},
    "configs": [{"name": n, "enabled": True} for n in ("read", "glob", "grep")],
}]
```

This list is the `tools` argument of `client.beta.agents.create` in the Python SDK.